**How do I make notes from Claude easy to read on my phone? Do I ask for the same formatting as a regular file?**

Apple Notes needs a different structure than a normal file output. When Claude creates content for it (through the "Read and Write Apple Notes" extension in the Claude desktop app on a Mac), ask for three things: HTML `<br>` tags for spacing between lines and sections, abbreviations for brevity, and quick-reference information first. An instruction like this covers all three:

```
Format for Apple Notes on my phone. Use HTML <br> tags in order to create
natural line breaks. Use abbreviations and keep it scannable - clear headers,
quick reference info only, cut verbose explanations.
```